**A script to re-upload nothing**

A developer of a language-tutoring app writes a migration ticket: "Once our own key is live, confirm that Anthropic has moved students' old practice sessions onto it." The ticket expects a step that doesn't exist.

With customer-managed encryption keys (CMEK), a key in the customer's own key management service protects data that Anthropic stores, but only data written after the key takes effect. Prior chats, files and sessions are not re-encrypted. They stay under Anthropic's key.

So the tutoring app's stored data falls into two groups, divided by the moment the key takes effect. Sessions written before that moment remain under Anthropic's key, and sessions written after it come under the customer's key. The developer can close the ticket and note that dividing line instead.